**Retrospective: the eval we almost left on one laptop**

**Background.** Our Claude-powered search assistant was costing more than we liked. We started `/claude-api cost-optimize`, the claude-api skill's workflow for cutting spend while quality holds. That workflow sent us into eval building, the process behind `/claude-api build-eval`, where we ended up with reviewed inputs, a grader, a runner script and a baseline score.

**The near miss.** With the baseline on screen, one of us wanted to jump straight back to trimming cost and sort out Git later. The intended order is the opposite. When `/claude-api hillclimb`, `cost-optimize`, `latency-optimize` or `migrate` leads into eval building, the step that settles the eval's commit is completed first, and only afterwards does work return to the workflow that started it.

**What we decided.** We considered skipping the commit, which suits a one-off eval with no rerun planned. Ours did not fit that description. We expect to rewrite the prompt again, to test on next quarter's traffic and to try the next model, and an eval is useful because it can be rerun at each of those points.

**What we committed.** We took the recommended set: the runner, the input examples, the grader and `.claude/hillclimb/<flow>/` without its `traces/` folder of transcripts. The commit message gave the flow's name and its baseline score. Then we went back to `/claude-api cost-optimize`.

**Next quarter.** Response time is our following target. The same committed eval is ready for `/claude-api latency-optimize`, which cuts response time while quality holds.